`name` and `description` are the fields of a Claude API tool definition that explain the tool in words. The recommended `name` is clear and descriptive, in the style of `search_database`, `send_email` or `get_weather`. The recommended `description` is detailed, because Claude relies on it when deciding whether the tool should be used. Both fields are required on every user-defined tool.